**I'm a first-year teacher and I have to write most of my lessons from scratch. Which of the Claude for Teachers skills actually drafts a lesson, and can it follow the curriculum my school uses?**

The one you want is `k12-lesson-plan-creation`, one of four skills in Anthropic's anthropics/k12-teacher-skills repository. It builds lesson plans that are classroom-ready and aligned to academic standards. Alignment to your own curriculum is optional: the skill can match a plan to the curriculum you teach from, but that isn't required for it to produce a standards-aligned plan. If you already have a lesson in hand, `k12-lesson-differentiation` and `k12-lesson-prep` are the skills in the same repository that work from an existing lesson.